**Why fixing the helper agent alone doesn't clear the error**

A lead agent refers to a helper agent whose model has been retired, and sessions for the lead fail to start with a 400 error. Moving the helper to a newer model is necessary but doesn't finish the job in Claude Managed Agents (beta), since the lead's list still points at the helper's old version. A follow-up update to the lead, made after the helper's, must make the list reference the new version. The rule covers any agent that another agent lists.